On the third of the month, a bookkeeper named Hannah sits down with last month's figures for a client who sells candles on Amazon. The payouts don't line up with the calendar: one settlement began in the previous month, and another runs into the next.

The Amazon Selling Partner plugin, which links an Amazon Seller Central account to Claude and is currently in beta on the Claude marketplace, includes a skill for this named `finance-month-end-closer`. According to the listing, it closes and reconciles a seller's completed Amazon month. To do so it retrieves four things:

- the monthly activity
- the settlements that overlap the month
- the balances carried across month boundaries
- the payout statuses

The overlapping settlements and carried balances are the pieces behind Hannah's mismatch. The skill is described for a completed month, so last month qualifies, while the month still in progress does not fit that description.